**Claude Opus 5: disabled thinking fails only on some requests**

*`thinking: { type: "disabled" }` passes on most of my Opus 5 calls, but the ones with effort `max` get a 400. Bug?*

This is a rule of the Claude API for that model. Claude Opus 5 accepts disabled thinking only when `output_config.effort` is `high` or lower, meaning `low`, `medium` or `high`. Combining it with `xhigh` or `max` returns a 400. As TypeScript request fields:

```typescript
// accepted on Claude Opus 5
thinking: { type: "disabled" },
output_config: { effort: "high" },
```

```typescript
// 400 on Claude Opus 5
thinking: { type: "disabled" },
output_config: { effort: "max" },
```

Either lower the effort to `high` or below, or omit `thinking`, which runs adaptive thinking on Opus 5.